**Q: We use server-side fallback for Claude refusals. Are we missing out on the cache discount unless we pass the token ourselves?**

You aren't missing anything. Fallback credit, the beta Messages API feature that bills a retry on another model as if the conversation had been there from the start, is applied for you by server-side fallback. Client-side fallback applies it automatically too.

Handling the token yourself, by reading `stop_details.fallback_credit_token` from the refusal and sending it as `fallback_credit_token` on the retry, is for teams that write their own retry after a refusal. That path uses the beta `fallback-credit-2026-07-01` on both requests. If your application has no special retry logic to express, stay with server-side or client-side fallback.